`access_transparency` is a read-only field of Compliance Settings in the Claude API. It is a `BetaAccessTransparency` object whose `type` is `"enabled"` or `"disabled"`, and it shows whether Access Transparency is on for the organization. The beta endpoint `GET /v1/organizations/compliance_settings` returns it only when two conditions hold: the request sends the `anthropic-beta: efs-2026-10-01` header, and Access Transparency is available to the organization. Otherwise the field is omitted.